Phase 1 (Pilot) of a Claude rollout validates the configuration and produces the first proof points with a small group of champions. Admins and AI transformation teams recruit 1–2 champions per pilot department, enable initial connectors org-wide, and sequence security review by risk tier, commonly read-only first. They set the initial governance posture for skill and plugin sharing, define 2–3 success metrics upfront with feedback loops, and announce the launch. Champions install and try Anthropic's pre-built function plugins for their department, build 2–3 starter skills for their own work, and report what is working or blocked.